Sub-Group Analyses, Section 9.4.7 of protocols drafted by Anthropic's clinical-trial-protocol skill (anthropics/healthcare repository), explore whether the treatment effect is consistent across participant subgroups. The skill describes them as hypothesis-generating, not confirmatory. Its list of pre-specified subgroups covers age (<65 years vs ≥65 years), sex, race/ethnicity, baseline disease severity, and disease-specific groups such as biomarker status, disease stage or prior treatment. It also leaves room for additional subgroups relevant to the intervention and indication.